A `tools/list` response from an MCP (Model Context Protocol) server does not always contain every tool, because the listing is paginated. Under the 2026-07-28 schema, the server can add an opaque token marking the position just after the last item it returned. Its presence tells the client that further results may exist, without guaranteeing it. In `ListToolsResult`, this optional string field is called `nextCursor`.